**New to this. Once my system prompt is cached, what do I pay each time Claude Haiku 5.5 reads it back, and is the discount identical if I change models?**

Reusing cached content is billed as a cache read. On Claude Haiku 5.5, a read costs $0.01 per million tokens for prompts up to 100,000 tokens and $0.05 per million tokens for prompts over that length. Both equal 10% of the matching base input price.

The percentage varies by model. Cache reads cost 5% of base input on Claude Opus 5.6, Claude Opus 5.5, Claude Sonnet 5.6, and Claude Sonnet 5.5. They cost 2.5% on Claude Fable 5.2, Claude Mythos 5.2, Claude Fable 5.1, and Claude Mythos 5.1. Recalculate with the right figure whenever you switch.